**Choosing an effort level for each role in a Claude Managed Agents team**

In Claude Managed Agents (beta header `managed-agents-2026-04-01`), `effort` determines how hard Claude works on each inference call. For a team of agents it is the main way to control cost: a higher level allows more tokens per call, and a lower level caps that spending.

**Which values exist?** There are five: `low`, `medium`, `high`, `xhigh` and `max`. The field belongs inside the agent's `model` object and can be written as a bare string or as an object. These two Python forms request the same level:

```python
model = {"id": "claude-sonnet-5-5", "effort": "high"}
model = {"id": "claude-sonnet-5-5", "effort": {"type": "high"}}
```

**Does the role weigh evidence and make judgment calls?** Give it `high`. A researcher that must decide which science standards truly fit a teaching unit, instead of listing everything it finds, is a good candidate.

**Is the role routine, such as formatting or triage?** It can drop to `low`. Since each agent carries its own level, lowering one leaves the researcher's budget untouched, and the team pays for depth only where depth is needed.

**Will the model accept the level?** Not always. Support varies by model, and a model and level that do not go together are rejected when the agent is created.

**Can a single session ask for more effort?** Not through a per-session model override, because an effort level put there is not applied. The setting has to live on the agent itself.